**`build_rank_fusion_pipeline`**

`build_rank_fusion_pipeline` is the Python hybrid search builder in the Claude Cookbook's MongoDB Atlas recipe for Claude Managed Agents. It uses `$rankFusion` (MongoDB 8.0+), which runs a "vector" and a "lexical" pipeline and fuses them by reciprocal rank in one server-side aggregation. The fused list is cut to `k`, and the helper `_project_stage` adds the final `$project`.

```python
candidates = max(50, k * 10)
per_branch = max(k * 4, 20)
pipeline = [
    {"$rankFusion": {"input": {"pipelines": {
        "vector": [{"$vectorSearch": {
            "index": vector_index,
            "path": "embedding",
            "queryVector": qvec,
            "numCandidates": candidates,
            "limit": per_branch,
            "filter": {"status": {"$in": list(status_in)}},
        }}],
        "lexical": [
            {"$search": {"index": search_index,
                         "text": {"query": query, "path": LEXICAL_PATHS}}},
            {"$limit": per_branch},
        ],
    }}}},
    {"$limit": k},
    _project_stage(with_score=True),
]
```